Finding out whether a user is muted or is the host, and muting a user or sending a chat message, both go through feature controllers in the Zoom Windows Meeting SDK. Reading information looks like this:

```cpp
bool isMuted = audioCtrl->IsAudioMuted(userId);
bool isHost = participantsCtrl->IsHost(userId);
```

Changing the state of the meeting looks like this:

```cpp
audioCtrl->MuteAudio(userId, true);
chatCtrl->SendChatTo(L"user", L"hello");
```

The Zoom plugin's guide in anthropics/knowledge-work-plugins names the first group queries and the second group actions.